**A cleared message is free but still required**

A cleared turn-scoped system message (`clear_at: "next_user_message"` with a user message somewhere after it; Claude Messages API beta, header `mid-conversation-system-clear-at-2026-08-21`) adds zero input tokens to the response's usage and to a token count. It still belongs to the conversation history, so every later request must contain it verbatim. Three edits are off limits: dropping it, changing when it clears, and rebuilding it from current state such as a new timestamp or token count. On models with preserved thinking, any of them makes all later thinking blocks fail the prefix check, and a 400 error can follow.